Two roles in an organization carry nearly identical blanket permissions, one with a `_ga` suffix, and a new operations analyst wants to know what the suffix changes. Both actions show up on `organization` grants in the `anthropic_beta_rbac_role_permissions` data source of the Anthropic Terraform provider (public beta), which lists a role's permissions.

`capability_access_all` grants every product-feature entitlement except `inference_hooks_inspection`. `capability_access_all_ga` is narrower: it grants the subset of those entitlements that are for stable features, as that subset stands at permission-check time. The coverage is tied to the moment a permission is checked, so the analyst should not record it as a fixed list of features. The two modes share one limit, which is that neither `capability_access_all` nor `capability_access_all_ga` grants model-access entitlements.